Priya has written a TypeScript MCP server that looks up train timetables, and she wants it listed in a public directory instead of passing a repository link around in chat. The place for that is the MCP Registry, and the way in is `mcp-publisher`, the official CLI tool for publishing an MCP server to it.

She should plan around one condition: the MCP Registry is currently in preview. Breaking changes can happen before general availability, and so can data resets. If Priya runs into a problem with the MCP Registry while publishing, she can report it as an issue at https://github.com/modelcontextprotocol/registry/issues.